**Fixing a sign-in callback rejected for its referrer**

During Workforce Identity sign-in to Google Cloud's Agent Platform (formerly Vertex AI), Claude Desktop on 3P accepts the authorization URL's host as the referrer of the sign-in callback and can reject a callback that arrives from a different host. To resolve such a rejection, open the app log and find the hostname it reports. Then add that hostname to the space-separated list in `additionalRedirectReferrerHosts`, which is part of the `inferenceVertexWorkforceOidc` object.